**Claude Tag spend limit**

The Claude Tag spend limit is a monthly limit that someone saves in claude.ai. Until that happens, Claude Tag has no monthly limit of its own. Check the limit before you turn Claude on in a newly connected Slack workspace, including when you do so with the `anthropic_beta_claude_tag_slack_workspace` Terraform resource. That resource calls the Claude Tag API, which is in beta and is available to Claude Enterprise organizations only.